An onboarding wizard at a drone surveying company creates each customer's agent first and leaves server configuration for later. The wizard keeps failing with a `400` error: `MCP server URL host "{host}" is not allowed`.

The steps are in the wrong order for self-hosted Claude Managed Agents. A Model Context Protocol (MCP) server supplies an agent's tools, and its host has to be allowed before the agent is saved. First, put the exact hostname under `mcp.allowed_hostnames` in the settings file, including the port if the host runs other services:

```yaml
mcp:
  allowed_hostnames:
    - mcp.example.com:443
```

Second, apply the change. Only then add the MCP server's URL to the agent with the MCP connector. The wizard should save the agent as its last step, because any save attempted while the host is off the allowlist returns that same `400` error.